Total concurrency in a measured latency search is settled together with the decision rules and stays fixed for the whole search. The search compares many speed changes, called levers, to a Claude workload on an eval. One case is handled differently. Where concurrency or the number of items per request is itself the lever being tested, the whole job is timed at production's concurrency instead.